**The method is called `fromEnv()`, so JVM system properties are ignored, right?**

They are read, despite the name. `AnthropicOkHttpClient.fromEnv()` in the Anthropic Java SDK accepts Java system properties as an alternative to environment variables. The property names are `anthropic.apiKey`, `anthropic.authToken` and `anthropic.baseUrl`, and they correspond to `ANTHROPIC_API_KEY`, `ANTHROPIC_AUTH_TOKEN` and `ANTHROPIC_BASE_URL`. When a property and its matching variable are both present, the property wins.

Be careful with secrets, though. If you set a credential outside your code, use its environment variable and avoid the `-D` flag, because other users of the same computer might be able to read the command line. That warning covers the API key and the auth token.